Python 3.11 is the language version inside the container of the Claude API's code execution tool, which runs Claude's code on Anthropic's infrastructure. Five data science libraries come pre-installed: pandas, numpy, scipy, scikit-learn and statsmodels. Two more cover visualization, namely matplotlib and seaborn. The container has no internet access, so further packages cannot be installed at runtime.